Halfway through drafting a grant proposal, a nonprofit's writing agent stops, because its script exits on any 400 response. The script runs in a `limited` cloud sandbox on Claude Managed Agents (beta) and sent a Messages API request that tried to redeem a fallback credit. The error included `cannot be redeemed from a sandbox with restricted network access; retry without it`.

The job does not have to end there. After this particular 400, the request can be sent again with the fallback credit left off, so the script can check for that text and resend. Claude Code and the Claude Agent SDK make this retry automatically, which means only code calling the Messages API without them needs the extra step. The other fix is to move the call out of the sandbox.